**Blocked by a spend limit**

"Blocked by a spend limit" is a section at the top of Organization settings > Usage in Claude. It gives a view of how spend limits are affecting an organization. The section is built for usage-based Enterprise plans. An organization without usage-based seats gets a reduced version that shows only how many members are blocked or near their limit right now.